**Why is the output portion of Anthropic's billion-post Claude moderation estimate so small? Output tokens cost more than input tokens.**

The estimate counts output only for flagged messages, and it assumes few are flagged. Of 1 billion posts per month, 3% are flagged, and each flagged message produces 50 output tokens. That totals 1.5B output tokens, or 1,500 MTok (millions of tokens), compared with 28,600 MTok of input.

On Claude Haiku 5.5, 1,500 MTok at $0.50/MTok comes to $750 USD a month. On Claude Opus 5 or Claude Opus 4.8, the rate is $25.00/MTok and the output costs $37,500 USD. If your platform flags a different share of posts or gets longer replies, substitute your own numbers. Actual costs might differ from these estimates.